A help desk technician at a hotel group gets a ticket: Claude Desktop on a manager's laptop turns away her Claude Console sign-in. He doesn't know whether she picked the wrong organization or whether the company's list of allowed organizations is missing one.

The app's logs answer that. In the logs directory on the user's device, he searches `main.log`, and any numbered copies beside it such as `main1.log`, for `forceLoginOrgUUID`, the profile key that lists allowed organization IDs.

If a warning names the ID of a Claude Console organization that the company allows, he has that ID added to `forceLoginOrgUUID`. For any other warning about Claude Console sign-in, he has the manager sign out and sign in again with an organization that the key lists. He tells her first that, unless `deploymentOrganizationUuid` is set, earlier data can stop appearing after a sign-in to another organization.